**System messages that follow tool results need a lead-in**

A system message placed right after tool results carries a risk on Claude Opus 5.6: the model might ignore text in it, such as a decision or a handoff note. No error signals the problem, since the request succeeds. The remedy is to begin the system message with a line that introduces the text, and then give the decision or note.